**Fixing "subagent_type is required"**

Claude Code's `subagent_type is required` error, raised when Claude calls the Agent tool with no type and no general-purpose subagent is available, usually needs nothing from you. The message lists the subagents that the session does have, so Claude can retry with one of them. If the failures continue, add `general-purpose` to the main-thread agent's `tools: Agent(...)` allowlist or unset `CLAUDE_AGENT_SDK_DISABLE_BUILTIN_AGENTS`. Before v2.1.235, the same call failed with `Agent type 'general-purpose' not found`.